**Q: Upgrading my Python agent from a 0.0.x release. What happened to `ClaudeCodeOptions`?**

Claude Agent SDK for Python 0.1.0 renamed it to `ClaudeAgentOptions`, to match the SDK's new name (it was previously the Claude Code SDK). The rename of this options type was a breaking change, so every import and every type reference has to be updated, including type annotations and not only the line that builds the options object.

```python
# Before
from claude_agent_sdk import query, ClaudeCodeOptions
options = ClaudeCodeOptions(...)

# After
from claude_agent_sdk import query, ClaudeAgentOptions
options = ClaudeAgentOptions(...)
```

Searching your project for `ClaudeCodeOptions` and replacing each occurrence with `ClaudeAgentOptions` covers this part of the migration to 0.1.0 or later.